**Exact command, please: I edited a file under `config/` for our Claude Enterprise MCP tunnel and need Docker Compose to pick it up.**

Run this in the install's deployment directory:

```bash
docker compose stop tunnel-client &&
  docker compose up -d --force-recreate mcp-proxy tunnel-client &&
  sleep 5 && docker compose logs mcp-proxy
```

It stops the tunnel client, creates the proxy (`mcp-proxy`) and tunnel client (`tunnel-client`) containers again together, waits five seconds, and prints the proxy's log. Handle the two containers as a pair, because restarting the proxy alone can cut open calls.

In the printed log, look for `mcp-proxy listening`. Expect the host to take no new requests until the open calls end and the new tunnel client connects; avoiding that gap needs the separate no-gap procedure.